An IT administrator at a textile company has been asked to write a short inventory of what a new Claude add-on contains, so that each department knows which part concerns it. The company runs Infor M3.

The add-on is Infor Industry AI for Claude, and its Claude marketplace listing shows four included components:

- `m3-buyer` runs the operational buyer's work in Infor M3.
- `m3-customer-service-rep` runs the customer service rep's rush or expedited orders.
- `m3-foundation` answers single Infor M3 questions and actions for any role and gets new users started with Infor Industry AI.
- `m3-production-planner` runs the production planner's work in Infor M3.

Three of the four are tied to a particular job, while `m3-foundation` serves any role. The administrator's inventory should also record the plugin's stated requirement, the M3 connector (M3 BE MCP).